**Copied a working v2.0 federation rule to a setup that emits Entra v1.0 tokens, and Claude API exchanges now fail. Which rule fields are version-sensitive?**

Check `audience` and any client ID match. A v1.0 token's `aud` is the identifier URI you passed as `resource`, for example `api://<APP_ID>`, while a v2.0 token's `aud` is the audience app registration's client ID. Set the Anthropic federation rule's `audience` to the exact `aud` in your decoded token. The calling identity's client ID also moves: v1.0 puts it in `appid`, not `azp`. Those two claims never appear in one token, so a rule matching `azp` can never pass against v1.0. Confirm too that the rule's issuer is registered as `https://sts.windows.net/<TENANT_ID>/`.